"This lesson uses base-ten blocks — want me to make a printable set in case yours are short?" is a sample of the bolded offer that opens a closing message when a lesson relies on classroom equipment that paper can replace. Coins, dice and a hundred chart qualify as well. Word cards, a source excerpt and a sorting mat carrying the lesson's own categories are different, since the lesson wrote their content and the package includes them. The rule is the first item of Step 5c in Anthropic's `k12-lesson-plan-creation` skill.